A product operations agent on Claude Fable 5 draws on support tickets, sales notes and the engineering roadmap for a fitness app. Its developer sends bare commands such as "list the complaints about syncing" and gets accurate lists that miss what the team needed.

Stating the intent behind the request tends to improve results with Claude Fable 5. Context lets the model connect the task to relevant information instead of inferring the purpose itself, which matters most for long-running agents that draw on multiple workstreams. The template is:

```text
I'm working on [the larger task] for [who it's for]. They need [what the output enables]. With that in mind: [request].
```

Filled in for this app, it reads: "I'm working on next quarter's plan for the mobile team. They need to decide which sync bug to fix first. With that in mind: list the complaints about syncing."